**I assumed Priority Tier traffic on the Claude API skips our rate limits, since we committed to that capacity. Why was a request declined?**

Priority Tier doesn't bypass rate limits. A request assigned to Priority Tier pulls from two places at once: your Priority Tier capacity and your regular rate limits. If serving the request would exceed the rate limits, the Claude API declines it.

Running out has a different result in each case. When you go beyond committed Priority Tier capacity, the request falls back to standard tier. When the request would go beyond the regular rate limits, it is declined, so plan traffic against both.

Priority Tier is a legacy offering, available only to organizations with an existing commitment through their contract end date.